**Why `tasks/get` and `tasks/result` stay separate**

`tasks/get` was deliberately kept apart from the delivery of input requests (the server's requests for more information), which clients fetch with `tasks/result`, in Model Context Protocol (MCP) proposal SEP-2322, created 2026-02-03. The split serves implementations that keep task state on different infrastructure from the tool implementation itself. It lets `tasks/get` have a consistent latency profile regardless of the task's state. The authors recognized that this costs one extra round-trip to the server and noted that it could be optimized in the future if it becomes a problem.